**Decision guide: which input answers which question in a Claude Cowork cost investigation**

The cloud cost anomaly workflow in Claude Cowork draws on two kinds of input: connectors, which link Claude directly to your tools, and files in a working folder. Choose by the question you need answered.

*Will the numbers agree with Finance's?* Connect Snowflake. Claude can then query the warehouse's cost-and-usage tables, and the report runs against the data Finance sees.

*What was happening when the cost spiked?* Connect Datadog, which lets Claude match the spike to the traffic, deploy, or job running in that window.

*Did a code change land near the date the spend moved?* Connect GitHub so Claude can check what merged into the owning service around then. This connector is optional in the workflow.

*What counts as normal, and who owns each line?* These answers come from the folder. Gather the billing CSV, last month's report and the tag-to-team mapping in one place, then give Claude access to that folder in the Claude desktop app. Together the files provide the baseline and the ownership map. The folder is also the destination, since the anomaly report is written back to it.

*Will anyone act on the report?* That depends on pairing the ownership data with the right request. Ask Claude for the likely cause and owning team of every anomaly. When the files say who owns what, each item arrives with an owner attached, and the document reads as a to-do list rather than an FYI.